`client.Messages.New` is the method of the Anthropic Go SDK (anthropic-sdk-go) that creates a message. It takes two arguments: a `context.Context` and an `anthropic.MessageNewParams` value that carries the request parameters. The method sends POST /v1/messages. Two values come back, a pointer to an `anthropic.Message` and an `error`.

```go
// Signature
client.Messages.New(ctx context.Context, params anthropic.MessageNewParams) (*anthropic.Message, error)
```